An associate at a private equity firm doubts that any test of AI models resembles her days spent valuing companies and comparing them with peers. She asks a colleague whether anyone has built one that does.

Rogo has, according to Anthropic's article "How to evaluate new models." Rogo operates an AI platform for investment banks, private equity firms, and other financial firms, and to replicate financial work it built BigFinance Bench. The benchmark contains 928 open-ended research tasks written by finance professionals. They cover valuation, comparables, M&A, earnings quality, and screening. In Rogo's evals, models work open-book with tools, just as someone in finance would. That setup differs from public finance benchmarks, which the article says usually test a sub-skill or a final number with source text handed to the model.